Someone left Olwethu a config file with two unlabeled identifiers, and she has to work out which one names a group and which one names a person. She has just joined the platform team at a Claude Enterprise organization, and the file feeds a script that lists group membership.

The example response of the Claude API's List RBAC Group Members endpoint gives her a pattern to compare against. There, the RBAC Group ID begins with `rbac_group_` and the user ID begins with `user_`:

```json
"rbac_group_id": "rbac_group_012rppKaSVsmTo6NqRDXQXNF",
"user_id": "user_01WxYzAbCdEfGhJkMnPqRsTu"
```

Following that example, the value starting with `rbac_group_` is the one for the `rbac_group_id` path parameter in `GET /v1/organizations/rbac_groups/{rbac_group_id}/members`, while values starting with `user_` come back for the members. Access to the RBAC Groups API is for Claude Enterprise organizations only.